**Team proposal: what to put in our Claude Code project settings**

Our repository's project file is `.claude/settings.json`. This proposal uses only keys whose scope is any settings file, which means they are equally valid in user, local or managed settings.

**Worktree creation.** The `worktree` settings configure how Claude Code creates git worktrees, and three of them depend on the repository's layout:

- `worktree.symlinkDirectories`, so large directories are symlinked into each worktree and not duplicated.
- `worktree.sparsePaths`, so each worktree checks out only the directories needed.
- `worktree.baseRef`, to choose whether new worktrees branch from the remote default branch or from local HEAD.

**Team reminders during a turn.** `spinnerTipsOverride` supports adding tips to the spinner rotation or replacing the built-in ones. We propose adding, so the built-in tips remain. `spinnerVerbs` does the same for the verbs shown while a turn runs; nobody has asked for custom verbs, so we leave it out.

**Status line.** `statusLine` runs a command of our own to render a line below the prompt. We could point it at a shared command, or let each person set one in `~/.claude/settings.json`.

**Times.** We work across several regions. `timeFormat` can show interface times in UTC, and its other options are a 12-hour clock, a 24-hour clock and a strftime pattern. `timeZone` shows times in a zone other than the system's, for example the office's. The open question is whether to standardize on one of these or leave the choice to `.claude/settings.local.json`.